**Capacity planning for background compaction (Claude API, beta header `compact-2026-09-04`)**

Two resources need planning when an application summarizes a conversation in the background: context window space and rate limits. In background compaction, a request for a summary of the conversation runs concurrently with the conversation, and the returned compaction block replaces the summarized messages only after it arrives.

**Context window.** Starting the request frees no space. Until the swap happens, every new turn is appended to the full history, so that history keeps getting longer. The request therefore has to go out while the context window can still hold the turns that will arrive during the wait.

**Measuring size.** After each reply, a Python program can estimate the next request's size from the usage fields:

```python
conversation_tokens = response.usage.input_tokens + response.usage.output_tokens
should_compact = conversation_tokens > COMPACT_AT_TOKENS and pending is None
```

Output tokens belong in the sum because the reply just received becomes part of what the next request sends. Set `COMPACT_AT_TOKENS` near your real input budget. The variable `pending` holds the in-flight compaction request, or `None` if there is none.

**One compaction at a time.** The `pending is None` condition enforces a rule of the feature: no second compaction request starts until the first has been swapped in or has failed. A companion rule applies during the same period. New turns are appended, and messages already in the history are left unedited.

**Rate limits.** The summary request has no exemption, and it counts against your limits as any request does. While it is running, the application has two requests open at once where a blocking compaction loop would have one, so allow for that overlap when sizing traffic.